A security engineer has to work through the credentials buried in a legacy payroll codebase and decide which to rotate first. She needs to know where each one sits, what it unlocks and whether it looks live.

The `modernize-assess` command in the code-modernization plugin has Claude write `SECRETS.local.md` when credentials are found. For each credential the file lists a masked preview, the `file:line` location, the type, what it grants, a guess at whether it is production or test, and rotation advice.

Raw values are left out by default. A raw-value column is added only with the `--show-secrets` flag, and in that file alone. The flag goes after the system name, since a flag in first place would be read as the name:

```
<system> --show-secrets
```

With no git repo, the command tells Claude to refuse the flag.